To cache a growing conversation that ends in a one-turn reminder, mark the user turn that precedes the reminder and leave the reminder itself unmarked. The Claude API rejects the other arrangement with a 400 error, because a system message that clears after one turn is not eligible for caching. The two settings involved are `cache_control: {"type": "ephemeral"}`, which sets a prompt cache breakpoint, and `clear_at: "next_user_message"`, which scopes a `role: "system"` message to a turn under beta `mid-conversation-system-clear-at-2026-08-21`.